**Q: What do I have to say to get Claude Code to use the command-development skill from plugin-dev?**

The skill's README lists the requests that lead Claude Code to activate it. Asking to "create a slash command", "add a command", "write a custom command" or "define command arguments" will trigger it. So will questions about "command frontmatter", about YAML configuration, or about "bash execution in commands". The list also includes needing to "organize commands" or use namespacing, wanting to create commands that contain file references, and needing best practices for command development. The command-development skill is part of the plugin-dev toolkit in the anthropics/claude-plugins-official repository and gives guidance on writing Claude Code slash commands.